Tuning a Claude API prompt against a test set in which every case calls for a tool rewards calling tools more often, including when none is needed. The same drift appears with refusals and with escalation if the eval only ever rewards performing the behavior, because optimizing on one side yields one-sided results. Each such eval therefore needs cases where the action is right and cases where it is wrong. The requirement is listed as both-directions coverage in Claude Platform's eval health checklist.